**Q: Did the Amodeis both appear at Code w/ Claude in San Francisco in 2026? I remember a joint conversation, but not who ran it.**

Yes, both appeared together. At Code w/ Claude SF 2026, Anthropic's annual developer conference, Daniela Amodei (Co-founder and President) and Dario Amodei (Co-founder and CEO) took part in a fireside chat. The moderator was Ami Vora, Anthropic's CPO. They were not the only Anthropic speakers named in the company's May 12, 2026 recap: Boris Cherny, the creator of Claude Code, also presented during the San Francisco event.